**Briefing: D&B Digital Audiences in the Claude Marketplace**

D&B Digital Audiences is a plugin from Dun & Bradstreet that appears in the Claude marketplace under the tagline "Discover the Right Audiences Faster." Its intended users are marketers and media teams, and its purpose is to let them discover and explore audience segments without leaving Claude. An audience segment is a defined group of people or businesses that a campaign can target.

*Scale.* Dun & Bradstreet's listing puts the number of available segments at over 80,000. That count is not limited to Dun & Bradstreet's own segments, because it spans both the company and its data partners.

*Method.* Users work in natural language. The listing names three things that a team can do this way: discover relevant audiences, both business and consumer; explore targeting opportunities; and accelerate campaign planning.

*Origin of the data.* Dun & Bradstreet describes the underlying material as "trusted audience intelligence" and credits it to two names. One is Dun & Bradstreet itself, and the other is Eyeota, which the listing identifies as "a Dun & Bradstreet Company."

*Where to find it.* The plugin's page is at claude.com/marketplace/plugins/d-b-digital-audiences, and it carries an "Add to Claude" link. The segment count and the description of benefits on that page are Dun & Bradstreet's own claims about its product.